**The Worktree folder setting for a Claude Desktop SSH connection**

**Worktree folder** sets where Claude Desktop creates worktrees on a remote machine. To change it on an existing SSH connection, open the environment selector, hover over the connection under **SSH** or **Other machines**, and click the gear icon. Select **Edit connection…** if you see it. Enter a folder on the remote machine, such as `~/worktrees`, then select **Save changes**. Desktop keeps worktrees inside the project folder on a Windows remote machine, or when your organization restricts which folders sessions may use.